Automatic caching is one of two ways to enable prompt caching in the Claude Messages API, and it is the recommended start for multi-turn conversations. A single top-level `cache_control` field turns it on, and it manages the cache breakpoint, the point where the cached prefix ends, by itself. The alternative, explicit block-level breakpoints, suits prompts whose sections change at different frequencies. This Python SDK call uses automatic caching:

```python
client = anthropic.Anthropic()

response = client.messages.create(
    model="claude-opus-5-6",
    max_tokens=1024,
    cache_control={"type": "ephemeral"},
    system="You are an AI assistant tasked with analyzing literary works.",
    messages=[
        {
            "role": "user",
            "content": "Analyze the major themes in 'Pride and Prejudice'.",
        }
    ],
)
```